A portfolio manager reads an AI-generated analysis of a long report and immediately has three more questions, but each slow reply makes him less willing to ask the next one. Hebbia sees Claude's prompt caching as key for this moment. In Anthropic's Hebbia case study, follow-up questions are where users need rapid iterations on their analysis, and caching suits them because the document stays exactly the same while only a short prompt changes. Hebbia Product Manager Divya Mehta said, "Customers want the best answer in the fastest amount of time." She added, "With prompt caching, the minute users ask a follow-up question, we can load responses instantly." The case study says this speed will let users dive deeper into their analysis and explore different angles in real time.